# Post-incident review: an unsupported number in a newsletter drafted with Claude

This review describes an illustrative case for teams that build on the Claude API.

**What happened.** A food bank's tool asked Claude for a donor newsletter based on quarterly program notes. The draft gave a count of meals served that appeared nowhere in the notes, and an editor caught it.

**Classification.** This was a hallucination, meaning output that is factually incorrect or inconsistent with the context supplied. Even the most advanced language models, Claude among them, sometimes generate it.

**Investigation method.** For answers that look wrong, the team adopted chain-of-thought verification. The tool uses thinking with `display: "summarized"`, and an engineer reads the summarized reasoning in the `thinking` blocks, which can reveal faulty logic or a bad assumption.

**Prompt change.** The old prompt asked only for a draft. The new one has Claude draft first and then check itself:

```text
Write a donor newsletter using only information from these program notes.
<documents>
{{DOCUMENTS}}
</documents>

When the draft is done, go through each claim in it and find a direct
quote from the notes that supports it. Remove any claim that has no
supporting quote, and put empty [] brackets where it stood.
```

The brackets show the editor each place where a claim was taken out.

**Remaining risk.** One participant proposed dropping the editor's review now that the prompt verifies claims. The team declined. Techniques like these reduce hallucinations significantly but do not eliminate them, and critical information always has to be validated, above all when a high-stakes decision rests on it. The editor continues to check figures against the notes.